# Launch-day note: why our testers looked like new users

Our team built Sign in with Claude against a test OAuth app, then registered a production app. On launch day, teammates who had signed in many times during testing arrived with identifiers that matched nothing we had stored. This is expected behavior. (The feature is a Beta Service, and its endpoints, parameters and behavior can change.)

**Cause.** After a sign-in, the back end holds an ID token whose `sub` claim identifies the person. A `sub` is stable for one person within one OAuth app only. Every other app receives a different value, and that includes a developer's own test and production apps.

**What stays unchanged.** The first lookup still uses `sub`, not the email address. When an account already holds the token's `sub`, the back end starts its own session for that user.

**What handles the unfamiliar values.** For a `sub` we haven't seen, we search for an account with the same email address so that nobody ends up with two accounts. That search needs the `email` scope. Next we read `email_verified`, a claim that is either `true` or missing from the token.

- Priya had no account under her address. The app showed her our privacy policy and our own terms, then created one.
- Tom had an account under his address, and his token carried `email_verified` set to `true`. The app used that account without asking him to log in to it.
- Had Tom's token lacked `email_verified`, he would have needed to log in to that account once to prove that it was his.

For both Priya and Tom, the app saved the production `sub` on the account and then started our session. Their next sign-ins match on `sub` directly.